**New to this: does the git access that claude.ai sets up for a session still work once our runners are behind the self-hosted Agent Proxy?**

It does for github.com, provided the runner meets the requirements for using the Anthropic git proxy. That feature is called Anthropic-managed git.

Weigh one trade-off first if you block GitHub hosts at the Agent Proxy (public beta) with Claude Tag bundle rules or a request hook. Claude Code sessions can keep some GitHub access through Anthropic despite such blocks, and on a runner with Anthropic-managed git, more of it can remain available, for example calls to the built-in GitHub tools whose names start with `mcp__github__`. If limiting that access is your goal, run without Anthropic-managed git.